**Bucket attach in Enterprise Frontier Safeguards**

The first successful attach of a customer's bucket ties that bucket to the platform's Anthropic organization. This holds for Enterprise Frontier Safeguards (EFS) on Claude Platform with either Amazon S3 or Google Cloud Storage, even though the customer creates and holds the bucket. During the beta, talk to your Anthropic account team before attaching, because the attach can affect whether Transcripts and Safety Cases arrive in your organization's buckets, your own included.